# Worked example: three pull requests under the Claude Approvals starter policy

A repository has merged the Claude Approvals starter policy into its default branch as `.claude/approvals.yml` and deleted the `mode: observe` line, so the rules are enforced:

```yaml
version: 1
rules:
  - purpose: "A change takes two people. When Claude's review passes, one is enough and Claude approves."
    paths: ["**"]
    verdict: { claude: comments, seats: 2 }
    override:
      - { if: "claude/code_review = pass", verdict: { claude: approves, seats: 1 } }
  - purpose: "A change in a .claude folder takes two people."
    paths: ["**/.claude/**"]
    nested: inherit
    verdict: { claude: comments, seats: 2 }
```

**First pull request: edits `src/app.js`, and `claude/code_review` does not read `pass`.** Only the first rule matches, and its ordinary verdict holds. Two people have to approve.

**Second pull request: edits `src/app.js`, and `claude/code_review` reads `pass`.** The `override`, an alternative verdict under a condition, now applies. One person is enough, the author can be that person, and Claude can approve.

**Third pull request: edits `.claude/approvals.yml`, and `claude/code_review` reads `pass`.** The file matches both rules, since `**/.claude/**` covers everything under any `.claude/` directory, the policy file included. The first rule would accept one person and the second wants two. Approvals takes the strictest of the verdicts that apply, so two people are still required despite the passing review.

Suppose the third pull request deletes the second rule. It still needs two people, because a pull request that changes a policy file is evaluated with the default branch's rules. The looser policy reaches new pull requests after the merge and open ones at their next evaluation, and Approvals can read the earlier copy for a few more minutes.